At one company, only a legal technology analyst uploads documents to the review software, and the deal lawyer needs to tell him exactly what to do.

The load step of the ai-tool-handoff skill, in Anthropic's corporate-legal plugin, follows the practice `CLAUDE.md` on who loads. If Claude is the loader, it generates load instructions. Otherwise it generates a request like this one, where VDR is the virtual data room and CoC is change of control:

```markdown
## [Tool] Load Request — [Deal code] — [Category]

**Documents:** [N] docs from VDR folder [path]
**Load to:** [Tool workspace/matter]
**Extraction targets:**
- Change of control / assignment
- Exclusivity
- [etc. per `~/.claude/plugins/config/claude-for-legal/corporate-legal/CLAUDE.md`]

**Filter output:** Flag only where extraction target is present — no need for "no CoC clause found" for every doc.

**Return by:** [date]
```

The filter line keeps the analyst's results limited to documents that contain a target clause.